**Q: Our team uses the claude-for-legal ip-legal plugin. Am I right that a counter-notice usually needs a more senior sign-off than a routine DMCA takedown?**

Generally, yes. The takedown skill's counter-notice gate, the warning shown before delivery, names an approver drawn from your practice profile, under Enforcement posture → Approval matrix. The practice profile is the configuration that the plugin's cold-start interview writes about your enforcement posture, portfolio and approval matrix. The gate notes that counter-notices generally route above the "DMCA takedown (ordinary)" approver. Its stated reason is the federal-jurisdiction admission: signing a counter-notice consents to being sued in federal court. The specific person named depends on what your own matrix says.